**Do access tokens from Claude for Microsoft 365 pass through Anthropic's servers?**

Access tokens for an organization's cloud provider, connector or mailbox do not travel through Anthropic's servers when people use the Claude for Microsoft 365 add-ins. Security reviewers sometimes raise the question because of what they see in the browser. Claude account sign-in has no redirect, but Microsoft admin consent, MCP connector authorization and Google sign-in for Vertex AI all end with the identity provider sending the browser to a page on `pivot.claude.ai`.